Exactly 32000 Hz is the sample rate that raw audio needs before it can be sent through a virtual microphone in the Zoom Video SDK for Windows. The remaining requirements are uncompressed PCM, a bit depth of 16-bit signed, a single mono channel and little-endian byte order. These rules appear in the audio format table of Send Raw Audio, an example in the Zoom plugin, which singles out the rate as required by the SDK.